Support engineers at a smart-thermostat maker receive zipped log bundles from customers, and a developer wants an agent to dig through them and propose a fix. His draft prompt tells the agent to install its tools first. In a cloud sandbox of Claude Managed Agents (beta), the Linux container for `cloud` environments, that line can go. Already installed are:

- Archives: `tar`, `zip`, `unzip`
- Search and text: `ripgrep` (`rg`), `grep`, `sed`, `awk`
- JSON and YAML: `jq`, `yq`
- HTTP clients: `curl`, `wget`
- Changes: `git`, `diff`, `patch`
- Builds: `make`, `cmake`
- Editors and terminal: `vim`, `nano`, `tmux`

The agent can unpack a bundle with `unzip`, search it with `rg` and express the fix with `diff`. His idea of reproducing bugs in containers needs more care, because `docker` is included only with limited availability.